**Q: I'm new to MCP extensions. How does my server actually tell Claude "I have skills"? Is there a flag somewhere?**

An MCP server announces skills by declaring the Skills extension in its `server/discover` response. Add these members to that response, alongside its other members, which are left out here:

```json
{
  "supportedVersions": ["2026-07-28"],
  "capabilities": {
    "resources": {},
    "extensions": { "io.modelcontextprotocol/skills": {} }
  }
}
```

`supportedVersions` names MCP revision 2026-07-28, which the server must serve over Streamable HTTP, or over stdio for Claude Code. Under `capabilities`, both `resources` and the extension identifier `io.modelcontextprotocol/skills` take an empty object. The server then needs to answer `skills/list`, `skills/get`, and `resources/read`. The TypeScript SDK (`@modelcontextprotocol/server` 2.5.0) can make this declaration for you.